**Q: Field technicians upload photos of equipment labels, and plenty arrive flipped, out of focus or grainy. Does Claude Fable 5 have any way of coping?**

Yes. Claude Fable 5 is trained to use two kinds of tools on difficult images: bash tools and crop tools. The training covers images that are flipped, blurry or noisy, which matches the three problems in your uploads.

Since this ability works through tool use, give Claude Fable 5 access to bash and crop tools in the workflow that processes the photos, so the model can apply them when a label is hard to read as submitted. Then try it on a sample of your worst uploads to see how it handles them.